**Email thread: two reviewers disagree about a Claude summary**

**From: Priya**
I rated the motion summary that Claude produced as excellent. Tomas rated it poor. How can we be this far apart?

**From: Tomas**
It's short, I'll grant that. But it lays out the plaintiff's position in detail and gives the defense one dismissive line.

**From: Dana (project lead)**
This split is normal. Evaluating summaries is notoriously challenging, clear-cut objective metrics are often missing, and readers value different things. We should have agreed on criteria first. Six are worth considering for legal summarization with Claude: factual correctness, legal precision, conciseness, consistency, readability, and bias and fairness. You were each scoring a different one.

Tomas, your objection falls under bias and fairness, which asks for an unbiased and fair depiction of the legal arguments and positions. Priya, you rewarded conciseness, but that criterion has two halves: boil the document down to its essential points, and keep the important details while doing so.

**From: Priya**
Understood. What should I check on a second pass?

**From: Dana**
Read it against the motion for factual correctness, meaning the facts, legal concepts and key points are represented accurately. Next comes legal precision: the terminology and each reference to a statute, case or regulation must be correct and aligned with legal standards.

**From: Tomas**
And the last two?

**From: Dana**
Readability depends on the reader. The text should always be clear, and since this one goes to a client who is not a legal expert, confusing jargon has to come out. Consistency applies once we have several documents: every summary in the batch should share one structure and approach, so compare this one with the others.